Block's internal AI agent reached 4,000 active users out of the company's 10,000 employees, as Anthropic reported in its October 30, 2025 article "Building AI agents for financial services." Those users spanned 15 different job profiles, in sales, design, product, customer success and operations. The article added that adoption doubled in one month and that user engagement increased 40-50% weekly as employees found new ways to use the agent.